**Automatic import of earlier third-party sessions**

Automatic import in Claude Desktop on third-party (3P) can bring in sessions from an earlier third-party configuration on the same computer. It is independent of two managed configuration settings under `claudeAiImport`: `enabled`, which turns the import wizard on, and `allowedOrganizationUuids`, which limits the claude.ai organizations a user may import from. Neither setting affects the automatic import of those earlier sessions.